Closing the Claude Console dialog while you correct something in AWS doesn't cost you the retest. A repaired Amazon S3 bucket for Enterprise Frontier Safeguards (beta) can be checked again from **Storage destinations**: choose **Finish setup**, followed by **Test setup**. A failure that persists after your fix should be reported to your Anthropic account team. If you kept the dialog open the whole time, the button you need is **Test again**.